**Code review: blocking permission bypass in a team's Claude Code dev container**

The pull request adds Claude Code to the team's existing dev container (a shared Docker development environment) through the Claude Code Dev Container Feature. It also adds these Dockerfile lines:

```dockerfile
RUN mkdir -p /etc/claude-code
COPY managed-settings.json /etc/claude-code/managed-settings.json
```

The copied file sets `permissions.disableBypassPermissionsMode` to `"disable"`.

**Comment 1, on the setting.** This is the right key for the stated goal. Placed in managed settings, it prevents engineers from using `--dangerously-skip-permissions` at all. On Linux, Claude Code reads this path and applies it at the highest precedence in the settings hierarchy.

**Comment 2, on delivery.** The Dockerfile lives in the repository, so anyone with write access can change or remove the copy step. Server-managed settings avoid that: they deliver managed policy from the claude.ai admin console, outside the repository. I suggest moving the policy there.

**Comment 3, on the author's question about allowing the flag later.** Skipping permission prompts takes away the opportunity to review tool calls before they run. Should the team permit the flag, pair it with network egress restrictions so that a bypassed session can reach less, and keep to trusted repositories, since a malicious project could exfiltrate anything accessible in the container, including `~/.claude` credentials.

**Comment 4, on the "missing" reference files.** Another reviewer asked why the three files of the reference configuration in `anthropics/claude-code` were not copied: `devcontainer.json`, `Dockerfile` and `init-firewall.sh`. None of them is required when Claude Code comes in through the feature. They illustrate one way of combining the pieces, so the omission is fine.